### Getting access to spend caps on Managed Agents sessions

*I'm just starting out and we run on Google Cloud. I heard session budgets are generally available for the Opus models and beta for everything else. True? And is there something I have to send to use them?*

The first part is mistaken: session budgets, the hard dollar caps on Claude Managed Agents sessions, are in beta on every model, Opus included. The beta status is the same on all three supported platforms:

- Claude API
- Claude Platform on AWS
- Claude Models on Google Cloud (Anthropic managed)

Your requests need the beta header `managed-agents-2026-04-01`. Beta headers give access to experimental features before they become part of the standard API. The feature is reached through Managed Agents only, not through the Messages API.